**Recognizing that Claude wants a tool run**

In the tool use workflow described by the Claude Cookbook's retrieval augmented generation guide (July 2, 2024), the tool's code executes on the client side, so the application needs to know when to act. Its job is to pull the tool name and the input out of Claude's request, execute the tool, and return the outcome to Claude in a `tool_result` content block. The signal that starts this work is in the Claude API response, where `stop_reason` has the value `tool_use`.